# Questions and answers: reloading VS Code during a Claude Code conversation

These answers apply to the chat panel of the Claude Code VS Code extension, which can live in an editor tab or a sidebar.

**Will my conversation survive a window reload or a VS Code restart?**
In an editor tab, yes: the tab reopens with the conversation in it. In the sidebar it depends on recent activity. The conversation returns if, within the last 10 minutes, you sent a message or Claude finished responding.

**My sidebar conversation didn't come back. How do I reopen it?**
Resume it yourself. Click **Session history** at the top of the chat panel, or open the sessions list from the Claude icon in the Activity Bar, and click the conversation.

**Claude was in the middle of a step when I reloaded. What happens?**
By default, Claude picks the interrupted step back up, as long as the reload interrupted it within the last hour.

**Why did Claude wait instead of continuing?**
Some situations make Claude wait for you even with the default in place. One of them is another Claude Code process having the same session open.

**Can I make Claude always wait after a reload?**
Uncheck the extension's `continueAfterReload` setting.

**Can I control this with environment variables instead?**
Not with those whose names start with `CLAUDE_CODE_RESUME_`. The chat panel is unaffected by them, whether you set them in VS Code's environment or through the `environmentVariables` setting.